`session.thread_terminated` is the event type of `BetaWebhookSessionThreadTerminatedEventData` in the Claude API's beta webhooks. Its data includes `session_thread_id`, the ID of the session thread that the event refers to, and `session_id`, the ID of the session that triggered it. The remaining fields are `organization_id`, `workspace_id` and the deprecated `id`.

```json
{
  "type": "session.thread_terminated",
  "organization_id": "<organization ID>",
  "session_id": "<session ID>",
  "session_thread_id": "<session thread ID>",
  "workspace_id": "<workspace ID>",
  "id": "<session ID, deprecated field>"
}
```